Someone debugging a Claude API integration may read the reasoning text in a response and take it for Claude's exact internal words. It is actually a digest: a separate model wrote it from the full thinking and preserved the main ideas. Needing the original is rare, and a developer in that position should write to sales@anthropic.com, the address of Anthropic sales. The digest itself is the text of the response's thinking block.